Anthropic's "Finishing work" text, written for the system prompt of a Claude Fable 5.2 agent, begins like this:

```text
# Finishing work
Please avoid stopping while you still owe work the user asked for. Be persistent and do not stop unless needed.
```

A later line tells the model that if it notices itself inviting the user to redirect it or offering to wait, it should proceed on the next part of the task. The text ends by saying that it does not override the need for confirmation on risky or destructive actions.